Some origins of a Claude Tag setting come with an identifier and some don't. If the organization's Slack defaults supplied the value, the Claude Tag API (beta, Claude Enterprise organizations only) reports the type `slack_default` with no ID field, and the built-in default is reported as `default`, also without one. If the workspace supplied it, or settings stored on the workspace's Grid did, the source object always carries a non-null workspace ID, as in `{"type": "slack_workspace", "slack_workspace_id": "slws_011CZkZnWa7xPc3uJfZe5LgT"}`. That type is `slack_workspace`.